**Decision guide: code or Claude subagent in an email-agent listener?**

Anyone extending the email-agent demo from the anthropics/claude-agent-sdk-demos repository has to decide which parts of a task belong in the listener, the TypeScript file that handles an email event, and which belong to a Claude subagent spawned with `context.callAgent()`. The demo's rule is to keep control flow in code and delegate intelligence to AI.

Write TypeScript when the step is complex logic such as control flow or an email operation. Ask a subagent when the step is a nuanced decision such as categorization, sentiment or extraction. The demo's five use cases show where the line falls:

| Use case | Subagent's part | Code's part |
|---|---|---|
| Smart categorization | Determines the category | Applies labels |
| Sentiment analysis | Detects urgency | Prioritizes |
| Content extraction | Extracts structured data such as invoices and dates | Receives the structured result |
| Decision routing | Classifies the message | Forwards it to the right team |
| Summarization | Summarizes threads | Stores the summary in a database |

In each row the two sides meet at a structured response. The listener calls the subagent, gets back data that has been validated against a schema, and branches on that data. This loop of code calling AI and then acting on the output is why the demo describes its design as "recursive".

A task with more than one judgment does not have to fit into a single call, since any listener can spawn multiple agents as needed. A listener could, for example, use one call to classify a message and another to extract its dates. Check availability before depending on this path: the demo's Finance Email Labeler marks its `callAgent()` version as applying "when callAgent is implemented".